**Q: Where do author and version go in an Agent Skills SKILL.md? I assumed `version: 1.0` sits right under `name`.**

The Agent Skills specification defines no top-level `version` or `author` field. Properties like these are nested under the optional `metadata` field, as in this frontmatter:

```markdown
---
name: pdf-processing
description: Extract PDF text, fill forms, merge files. Use when handling PDFs.
license: Apache-2.0
metadata:
  author: example-org
  version: "1.0"
---
```

The `author` and `version` keys are indented beneath `metadata`, while `name`, `description` and `license` stay at the top level. The version is written as the quoted string `"1.0"`, which fits the definition of `metadata` as a map from string keys to string values. Only `name` and `description` are required here; `license` and `metadata` are optional.